# Earlier versions of the Claude computer use tool

The computer use tool gives Claude screenshot, mouse, and keyboard control of a desktop that your application runs. Its toolset form, `computer_toolset_20260801`, is sent with no beta header. Two older versions remain available in beta, and each one needs its own beta header on every request.

| Tool version | Beta header |
| --- | --- |
| `computer_20251124` | `computer-use-2025-11-24` |
| `computer_20250124` | `computer-use-2025-01-24` |

## Which models use which version

The `computer_20251124` version works with eleven models: Claude Fable 5.1, Claude Mythos 5.1, Claude Fable 5, Claude Mythos 5, Claude Opus 5, Claude Sonnet 5, Claude Opus 4.8, Claude Opus 4.7, Claude Opus 4.6, Claude Sonnet 4.6, and Claude Opus 4.5. Amazon Bedrock accepts it on several additional models.

The older `computer_20250124` version serves Claude Sonnet 4.5, Claude Haiku 4.5, Claude Opus 4.1, Claude Sonnet 4, and Claude Opus 4.

Appearing in these lists does not mean that a model is still offered. On Anthropic-operated platforms, four of the five `computer_20250124` models are retired: Claude Sonnet 4.5, Claude Opus 4.1, Claude Sonnet 4, and Claude Opus 4. Claude Opus 4.5, from the `computer_20251124` list, is deprecated on those platforms. Partner-operated platforms follow retirement schedules that they set themselves.

## Token overhead

Both earlier versions add tokens in two places. The system prompt grows by 466–499 tokens, and each tool definition costs about 735 input tokens, a figure measured with `computer_20250124`. Neither number describes `computer_toolset_20260801`, which has its own overhead figures.